**Counting runs versus starting and erasing them**

A real-estate listing writer has three screens: one starts a new agent run, one erases a run for good, and one shows a table of all runs for the sales team. The developer needs to know which screens can get by on read-only access.

Claude Models on Google Cloud (Anthropic managed) calls these runs sessions, and Google Cloud IAM guards each route with one permission:

| Screen | Route | Permission | Roles |
| --- | --- | --- | --- |
| Start | `POST /v1/sessions` | `sessions.create` | Admin, User |
| Erase | `DELETE /v1/sessions/{session_id}` | `sessions.delete` | Admin, User |
| Table | `GET /v1/sessions` | `sessions.list` | Admin, User, Viewer |

Admin, User and Viewer stand for `roles/claude.admin`, `roles/claude.user` and `roles/claude.viewer`. The table screen runs on Viewer. Starting and erasing need User or Admin, and a Viewer that attempts either receives an HTTP 403 error.